A newsroom fact-checking tool runs a lead agent with several helpers. Between turns, an editor asks that one unreliable site be shut out. The developer wants to do this without restarting and needs to know which agents will notice.

In a multiagent Claude Managed Agents session, updating an idle session's tools changes the web domain lists of the coordinator (the lead agent) for every thread, starting from that thread's next turn. The helpers are roster agents, and they are bound by the coordinator's current lists. Adding the site to the coordinator's `blocked_domains` shuts it out for them too, since block-lists union. `web_search` and `web_fetch` each carry their own list, so both entries need the change.

A roster agent's own lists stay as defined at session create. If a helper's `allowed_domains` omits a site, the session tools update cannot open that site for it.